**Required claims in a Sign in with Claude ID token**

Four claims decide whether an ID token from Sign in with Claude (beta) is accepted after its signature is verified. Reject the token if any row fails.

| Claim | Requirement |
|---|---|
| `iss` | equals `https://identity.anthropic.com/users` |
| `aud` | equals your client ID |
| `exp` | lies in the future |
| `nonce` | matches the random value stored in Step 1, when sign-in began |

Most JWT libraries handle the signature and `exp`. Many test `iss` and `aud` only if given the expected values, so provide them. The `nonce` comparison is yours to write.